Querying rep actions across an entire Common Room workspace takes a preliminary lookup, since the analytics filter must contain `personaIds` or `memberIds`. The ids come from listing objectType `Persona` and keeping each one with a null `parentId`. One year is the longest window allowed, and its `start` and `end` carry the user's offset (as in `2026-09-01T00:00:00-04:00`) alongside a `timeZone` value. The Common Room plugin's roi-attribution skill gives these as rules for each `commonroom_query_analytics` call.